**Removing a Claude Tag Bundle from Slack**

To take a Claude Tag Bundle off a Slack channel or Slack workspace, send a DELETE request for the Bundle Target, the entry that stands for that attachment. Sending the request a second time results in a 404, so code that retries a detach should expect that status. The Claude platform's beta organization API names this operation Detach Bundle:

```
DELETE /v1/organizations/claude_tag/bundles/{bundle_id}/targets/{target_id}
```